**Required keys and nullable values in `REPORT_SCHEMA`**

`REPORT_SCHEMA`, the JSON schema used by the report step of the Claude Cookbook vulnerability detection agent (Python Claude Agent SDK, April 22, 2026), lists every key in `required` so that the model, `claude-opus-4-7` in the notebook, never silently drops a field. A field that doesn't apply can be `null`, which the type `["string", "null"]` permits. The model then has no need to guess which fields are optional. `severity` is the exception, as it accepts only a string.

```python
"recommendation": {"type": ["string", "null"]},
```

```python
"required": ["id", "category", "severity", "file", "description", "recommendation"],
```